The GIS Cloud MCP server, the link between Claude and a user's GIS Cloud account, includes tools that retrieve information. GIS Cloud's Claude marketplace listing shows these read tools among its tool names:

```
get_attribute_stats
get_bookmark
get_current_user
get_datasource
get_feature
get_form
```

Each name starts with `get_` and points to the item it fetches: attribute statistics, a bookmark, the current user, a datasource, a feature or a form.